**Avoiding a connection to every MCP server at startup**

A host application configured with many Model Context Protocol (MCP) servers can leave them unconnected at launch. It keeps a registry that lists each available server with a high-level description. Once the model decides that a server's capabilities are required, the host connects to it. When a connected server stops being relevant to the task at hand, the host drops the connection and context is freed. MCP's client best practices call this dynamic server management, an extension of progressive discovery (loading on demand) from individual tools to whole servers.